A third grader who handles fraction strips well picks a wrong answer, and his teacher realizes he did not know the word "partitioned."

Anthropic's `k12-check-for-understanding` skill tells Claude to keep every string a student reads at the grade's reading level: stems, choices, directions and figure `<title>`/`<desc>` text. Above-grade wording puts a second question inside the first, and the student lands on a wrong choice that reports a misconception they don't have.

Terms the grade's instruction teaches stay, so *numerator*, *denominator* and *equal parts* belong in a grade 3 item. Every other word is one the grade already has: "split into 4 equal parts", not "partitioned into fourths"; "find", not "determine". Because a standard's wording is written for adults, the meta block quotes it verbatim for the teacher, and the item says the same idea in students' words.